Sofia is reviewing her company's Claude Code plugin marketplace after several plugins refused to install. She wants to know which entries are at fault.

Each marketplace entry declares a source path, and Claude Code won't install or load a plugin when it can't resolve that path to a location inside the marketplace's own directory. The refusal covers four cases:

- A path that is absolute, climbs out with `..`, or is spelled like a network path.
- On macOS and Linux, a path with a backslash anywhere after the leading `./`.
- In a marketplace fetched from a remote source such as git or a URL, an entry that reaches its target through a symlink resolving outside the marketplace directory.
- A relative entry in a marketplace added from a direct URL to its `marketplace.json`, because Claude Code downloads only that file.